**Briefing: the Quarkus Agent plugin**

Quarkus Agent is a plugin listed in the Claude plugin marketplace, at claude.com/marketplace/plugins/quarkus-agent. Quarkus makes it, and it is meant for work on Quarkus applications.

*What it is.* The plugin is an MCP server, meaning a server that offers tools to an AI agent through the Model Context Protocol. Its intended users are AI coding agents. The listing describes it in one line: "MCP server for AI coding agents to create, manage, and interact with Quarkus applications." That line names three kinds of work, which are creating a Quarkus application, managing one, and interacting with one.

*What it provides.* According to the listing, the server's tools cover five areas:

1. Project scaffolding
2. Dev mode lifecycle
3. Extension skills
4. Dev MCP proxy
5. Documentation search

These tools are what an AI coding agent receives from the Quarkus Agent server when it works with a Quarkus application.

*Listing details.* The marketplace page credits Quarkus as the maker and includes a link for viewing the plugin's source. The page showed 1,076 installs when these details were recorded.